A birdwatching app has run its sighting-review agents from one Terraform configuration for months, and nobody ever said which Amazon Bedrock project they belong to. Now the team wants an experimental set of agents kept apart in a second project, and wonders where the first set has been living.

For Claude Managed Agents on Amazon Bedrock, the Anthropic Terraform provider reads the project from `workspace_id`. When a `platform = "bedrock"` block leaves that argument out, the project is `default`, so the original agents are there. The experimental configuration names the other project by its ID, which starts with `proj_`:

```hcl
provider "anthropic" {
  platform       = "bedrock"
  aws_region     = "us-east-1"
  aws_account_id = "123456789012"
  workspace_id   = "proj_01AbCdEf23GhIj"
}
```

That project has to be created outside the provider. The provider neither creates Amazon Bedrock projects nor checks that the named one exists.